On a research ship with an unsteady satellite link, Ingrid's MCP client occasionally hangs forever after starting a sonar analysis. The server accepted the job, but the message announcing it went missing on the way.

The Model Context Protocol proposal SEP-1686 (created 2025-10-20) anticipates this. A server that creates a task, a piece of work that can be queried by task ID, is required to send `notifications/tasks/created` to say that polling can begin, but on a degraded connection the notification can be lost in transit. Clients should implement reasonable timeout behavior and fall back to the original request's response. That works because tasks leave the original request/response flow intact: the request still gets a response eventually. Ingrid limits how long her client waits for the notification, then waits on the response.

SEP-1686 is kept as a historical record of the experimental `2025-11-25` tasks feature.